To bound how much an advisor model generates each time the executor model consults it on the Claude Messages API, set a per-call ceiling that covers the advisor's thinking plus its text. The ceiling can be no lower than 1024 tokens. Without one, the advisor model's own output cap applies. It is set with `max_tokens` inside the beta advisor tool's definition:

```json
{"type": "advisor_20260301", "name": "advisor", "model": "claude-opus-4-8", "max_tokens": 1024}
```